`multiagent`, once set on a Claude Managed Agents (beta) agent, rules out two uses of that agent by others. Another agent can't include it in a roster, the set of agents a coordinator delegates to. Another agent also can't name it in `workflows.predefined_agents`, the list of existing agents available to dynamic workflow runs. The restriction covers either type of the block, `multiagent_20261001` included, so an agent given that block in order to use dynamic workflows falls under it.